`AnthropicGoogleCloud` is a beta client in the Anthropic TypeScript SDK family that supports Claude Models on Google Cloud (Anthropic managed). It is installed from `@anthropic-ai/google-cloud-sdk`.

```bash
npm install @anthropic-ai/google-cloud-sdk
```

To give the client a workspace ID, pass `workspaceId` to its constructor, or define the `ANTHROPIC_GOOGLE_CLOUD_WORKSPACE_ID` environment variable. The Google managed offering is handled by a different client, `AnthropicVertex`.